`ZOOM_VIDEO_SDK_SECRET` is the environment variable used for token/JWT signing in a Zoom Video SDK Android setup. The Android reference in the video-sdk skill of the partner-built Zoom plugin (Anthropic's knowledge-work-plugins repository) gives its requirement as "Yes (server only)", so it is mandatory but belongs on the server alone. Developers obtain the value from Zoom Marketplace, under the Video SDK app's App Credentials.